**Semantic search and its limit in RAG**

Semantic search matches a query to text by meaning, not by exact wording. In a retrieval-augmented generation (RAG) pipeline, that focus means it doesn't always return the best results when it runs alone. Anthropic's Claude with Google Cloud's Vertex AI course points out that some queries need exact term matches, and semantic search might miss those terms.